**Avoiding the deprecated `onService` form in the Zoom Contact Center iOS SDK**

To stay clear of a deprecated name when working with the Zoom Contact Center iOS SDK, check whether the `onService` method name ends in `description:`. The iOS reference map of the partner-built Zoom plugin for Claude, in Anthropic's knowledge-work-plugins repository, marks the shorter three-part form, `onService:error:detail:`, as deprecated. The form it recommends adds one more part at the end and is named `onService:error:detail:description:`.

```
onService:error:detail:description:
```